**Claude Science desktop app cutoff date?**

*One date or several? I've seen two quoted.*

Two dates are correct, because the end of access to the Claude Science desktop app depended on the plan:

- **Pro, Max, Ultra and Team plans:** December 16, 2026
- **Enterprise plans:** January 8, 2027

Someone on a Max plan therefore lost access on December 16, 2026, while a member of an Enterprise organization had until January 8, 2027. The standalone app has now closed for all five plans, and Claude Science is in Claude. Saved work won't be deleted, though it doesn't transfer by itself; you add it to Claude at claude.ai/move-claude-science.